Customer-held storage is the exception, not the default, in Enterprise Frontier Safeguards (EFS) for customer traffic (beta). EFS sends Sealed Safety Data, encrypted copies of Claude prompts and responses, to a bucket, and an optional customer-managed key encrypts a workspace's data. Anthropic recommends that the platform serving Claude hold both, unless a customer needs their own bucket and key. The choice also determines whom a key or bucket failure affects and whether a customer might see parts of the platform's prompts.